An `attachment` content block represents an attached file inside the `messages` array of an Inference hooks prompt frame, the body Anthropic sends to a Claude Enterprise organization's AI security server for a verdict. The block can share a user message with a `text` block, and `size_bytes` is null in this example:

```json
{
  "type": "attachment",
  "file_name": "q2-report.txt",
  "media_type": "text/plain",
  "size_bytes": null,
  "text": "Q2 revenue grew 14% quarter over quarter..."
}
```